This appears in the logs of a university lab's data-cleaning agent the day its tools move onto a lab server:

```
Environment env_... is a self-hosted environment. `resources` are not supported with self-hosted environments.
```

It is a 400 error from Claude Managed Agents. The lab's session still attaches an uploaded dataset as a `file` resource and its analysis code as a `github_repository` resource. Anthropic mounts both types into the container in a `cloud` environment, but a self-hosted environment rejects them; `memory_store` is the only resource type it accepts.

Delivering the content is now the lab's job. The session drops the two resources and carries pointers instead, such as the dataset's location and the repository address, through `sessions.create(metadata={...})`. The lab's orchestrator, the code that prepares the sandbox, reads those pointers and fetches the file or clones the repository before dispatch.